An organization-wide feed of Claude API spans, limited to metadata, can be set up from Python by an admin. You supply the observability platform's OTLP address and its authorization header, and the returned object carries an `id`. The delivered data lives with that provider rather than Anthropic, so the provider's retention and access controls govern it. The Anthropic SDK method for the job is `client.organization.telemetry_destinations.create`, which requires admin credentials:

```python
client = anthropic.Anthropic()

destination = client.organization.telemetry_destinations.create(
    endpoint_url="https://gateway.example.com/otlp",
    headers={"authorization": "Bearer YOUR_OBSERVABILITY_API_KEY"},
    traces={"content_mode": "metadata_only"},
    workspaces={"type": "all"},
)

print(destination.id)
```